# Case study: a Claude Enterprise MCP tunnel moves from Helm to `kubectl apply`

An infrastructure team installed the tunnel stack, the software behind its MCP tunnel in Claude Enterprise, with Helm and a setup token. Under that option the stack's setup component had created and added the certificate authority (CA), the CA key sat in the deployment, and the setup component issued and renewed the server certificate for the stack's proxy. Later the team decided to deploy its workloads with `kubectl apply`, and the tunnel stack was on the list.

**First finding: the setup token could not come along.** Deploying with `kubectl apply`, like deploying with Kustomize, requires your own server certificate.

**Second finding: the halfway option would not do.** One engineer proposed "your own CA", since it begins the same way as "your own server certificate": the team creates the CA and an Owner or Primary Owner adds it in claude.ai. After that the two diverge. With your own CA, the key lives in the deployment and the setup component handles the server certificate. With your own server certificate, the key lives in the team's certificate system and the team issues and renews the certificate. `kubectl apply` calls for the latter.

**Third finding: this was a replacement.** Changing the certificate option on a running install takes a second install, which replaces the first.

The resulting plan listed these tasks:

- Create a CA and keep its key in the team's certificate system.
- Have an Owner add the CA in claude.ai.
- Issue the proxy's server certificate and assign someone to renew it.
- Run a second install with `kubectl apply` to replace the Helm one.